**Why an advisor pairing behaves differently across Claude Code versions**

An Opus 4.8 advisor on a Sonnet 5.5 main model used to be attached, and Claude Code now treats it as less capable and leaves it off the main model's requests. A Sonnet 5.5 advisor on an Opus 4.7 or Opus 4.8 main model used to be turned down as less capable, and it is now accepted. Both reversals have one cause: before v2.1.287, Claude Code ranked several advisor pairings differently.